Early stopping on Claude Fable 5 takes two forms, both occasional and both seen far into long sessions. In one, the turn ends on text such as "I'll now run X" with no tool call behind it. In the other, the model asks for permission although it already has enough to go on. A reply of "continue" or "go ahead and do it end to end" is sufficient. A checkpoint instruction can also list valid reasons to pause: a destructive or irreversible action, a real scope change, or input that only the user can provide.